A reviewer named Sofia has to approve changes to her company's claude.ai plugin marketplace. She wants to test the exact commit under review, not whichever code the marketplace would normally synchronize from.

Validate Plugin Marketplace Repository (`POST /v1/organizations/plugin_marketplaces/validate_repository`) takes an optional `ref` body parameter, a string or null. A branch name validates the tip of that branch, and a full 40-character SHA validates that commit:

```json
{
  "repository_url": "https://github.com/example-org/example-marketplace",
  "ref": "9fceb02d0ae598e95dc970b74767f19372d61af8"
}
```

When `ref` is omitted, the endpoint reads the branch that a synchronization would read, which is usually the repository's default branch. If it is not the default branch, the `ref` field in the returned report says which branch was read.

The repository must be public on GitHub. The Plugins API is for Claude Enterprise organizations only, and neither Claude Platform (Claude Console) organizations nor organizations with HIPAA readiness enabled can use it.